The Claude Team plan has both a lower and an upper bound on size. It requires a minimum of two members, and it supports up to 150 seats, where a seat is the place assigned to one named individual. An organization already on Team that needs more than 150 seats can upgrade by migrating from Team to the Enterprise plan.